# Worked example: a Claude Managed Agent that opens a pull request

A developer wants an agent that fixes a failing test and opens a pull request. Claude Managed Agents is a hosted product: Anthropic runs the agent loop, the developer supplies an agent config and an environment config (the sandbox), and each run is a session.

**Repository access.** The repo is attached as a `github_repository` mount. That mount is filesystem-only, so it cannot create a pull request. The agent also declares the GitHub MCP server, and the work proceeds in three steps:

1. Edit the files inside the mount.
2. Push the branch with `bash`.
3. Call the GitHub MCP tool `create_pull_request`.

**Networking.** The environment uses `limited` networking. Because the agent declares an MCP server, the environment needs either `allow_mcp_servers: true` or that server's domain in `allowed_hosts`. With neither in place, session creation returns a 400 that names the blocked hosts.

**Credentials.** These are collected at session setup, after the config is settled. The job needs two of them. The GitHub MCP server gets a credential through `vaults.credentials.create()`, in a vault that already exists or that `vaults.create()` makes. The repo mount gets its own `authorization_token`.

**Kickoff.** A pull request is one checkable deliverable, so the session starts with `user.define_outcome` and a rubric, which is a list of explicit, independently gradeable criteria. One criterion here could be "a pull request is open and the named test passes." The harness grades the work and iterates until the rubric passes. The developer does not also send `user.message` as a kickoff, since a session starts with one of the two events and never both.